After copying a snippet into a homework-help site, a student developer sees a logo followed by an ordinary underlined link, with no border or background. Only half of the Claude button, from the Claude Platform OAuth beta, made it onto the page.

The button has two parts. The Button CSS, a `<style>` block that defines the `claude-button` class, goes in the page's `<head>`. The `<a class="claude-button">` element, which holds the logo and the words, goes wherever the button should appear. Its `href` points to the back-end route that starts the sign-in.

```html
<head>
  <style>
    /* the full Button CSS: .claude-button and related rules */
  </style>
</head>
<body>
  <a class="claude-button" href="/auth/claude">
    <!-- inline Claude logo SVG -->
    Sign in with Claude
  </a>
</body>
```

If the site's Content Security Policy doesn't allow inline styles, those rules go in the site's style sheet. The beta can change and might not suit production.